A vice president of engineering oversees many developers plus AI tools that turn user feedback into code changes. She is curious what another software company uses to keep such a setup organized, and how it groups its people.

Asana's engineering organization runs on Command by Asana, a product for managing large engineering teams. Anthropic's September 29, 2026 article on Asana says the organization uses Command to manage its automated coding loop, in which customer feedback is gathered, synthesized and passed to coding agents that produce pull requests. Earlier runs of that loop had bloated Asana's cycles with automatically generated changes, so cycle times and releases slipped.

The grouping she asked about is the team space. In Command, a team space holds a group of 10 to 12 engineers who work on one product.